An amateur-astronomy agent on Claude Sonnet 4.6 looks up cloud cover, considers the result, and then fetches rise times for targets worth observing. Its developer is replacing the fixed reasoning budget and hesitates over an opt-in string in the request's betas, afraid that deleting it will stop the reasoning between lookups.

The string, `interleaved-thinking-2025-05-14`, can go. Reasoning between tool calls is called interleaved thinking. Extended thinking (`thinking.type` of `"enabled"` with `budget_tokens`) offers it only with a beta and only on certain models. Adaptive thinking includes it: once the Claude API request sets `thinking.type` to `"adaptive"`, thinking between tool calls is always possible and no beta is involved. So the migration has three edits: remove `budget_tokens` and switch the type, set `output_config.effort`, and delete that beta. "Possible" does not mean guaranteed, since adaptive thinking happens when the request calls for it.